A raise in the math-proof plugin's siege skill, meaning a move from a proved goal to a more significant one, leaves the earlier result in place. The judge sub-agent does not retract the proved goal or its [AUDIT] lines, the entries recording that verify queries checked the proof. They stay in force as ordinary ledger entries, and the final document presents that result if the raised goal is not reached. Should a verify query find a gap in the earlier proof, though, its PROVED [GOAL] line must be retracted, and the judge decides afresh which statement is the goal.